**Avoiding a repeat attempt on every turn**

Once `claude-fable-5` has declined and `claude-opus-4-8` has answered, the next request in that Claude API conversation can bypass `claude-fable-5`. No attempt on it runs, nothing is billed for it, and the turn counts only against the limits of `claude-opus-4-8`. This happens when the follow-up still sets `fallbacks`, names `claude-fable-5` again, and opens with identical `system`, `tools` and messages. It is not guaranteed. Server-side fallback (beta) calls this best-effort behavior sticky routing.